**Is OpenTelemetry tracing for Claude just a debugging aid, or can I use it for evals and cost tracking too?**

*I've always thought of tracing as something you open when things break.*

Debugging is one use of several. Traces help you investigate requests that failed or ran slowly, but they also let you track token spend and latency, and you can build evals from the real traffic they capture. The Claude API and the Anthropic SDK trace three kinds of activity with OpenTelemetry: Messages API requests, tool uses, and Managed Agents sessions. A team running an agent could use the same traces to find a slow tool use, follow token spend over time, and pick real requests for an eval.